Members at a federal field office report odd behavior in Claude Desktop, and the support analyst finds only error events in the agency's telemetry collector. She wants more of the app's own log. In Claude for Government, **Application event level (Claude Desktop)** on the admin portal's **Config** page controls how much of Claude Desktop's own event log is sent to the collector, in addition to usage telemetry. The choices are **Off**, **Errors only**, **Warnings and errors**, **Informational**, and **Debug**, and the default is **Errors only**.

Raising the level gives her more events. At **Informational** and **Debug**, the application events also include each conversation's title. The title text is sent only when **Prompts** is selected in **Telemetry content capture**, the setting that chooses which content is added to telemetry.